A team lead is rewriting the criteria for annual reviews and notices that they reward sheer volume of drafts and reports, work that AI tools now help her staff produce. She looks for how others describe skill in this setting. Zapier's Head of Product Marketing, Joe Stych, answered a similar question in Anthropic's customer Q&A on Claude Cowork, a product that lets Claude access local files and complete tasks autonomously. He said that being good at the job looks different now, and explained: "It's less about doing the reps and more about knowing which reps to do." In his account, the weight moves from performing the repetitions toward selecting them. It is one practitioner's view, drawn from his marketing work at Zapier.